`created_at[gte]` and `created_at[lte]` are optional date-time query parameters on the beta List Agents endpoint for Claude Managed Agents on Amazon Bedrock. The `gte` parameter returns agents created at or after the given time, and the `lte` parameter returns agents created at or before it. Each bound is inclusive, so an agent created exactly at the boundary time matches.

```
GET /anthropic/v1/agents?created_at[gte]=2026-03-15T10:00:00Z
```